The lead processor is a plugin that Elli Rader, Chief Revenue Officer of Blank Metal, built in Claude Cowork. When a new lead comes in, it scores a fit rating, creates the deal in HubSpot, pulls contact info and posts a summary to Slack. Rader told Anthropic that it does not operate in isolation. It pulls from all of the firm's plugins and custom-built skills at once, giving a complete picture of how well a potential client aligns with what Blank Metal offers.